**Permissions in Claude Code's additional directories**

Additional directories are folders added to a Claude Code session through `--add-dir`, `/add-dir`, or the `additionalDirectories` setting. Their files follow the same permission rules as the original working directory. Claude can read them without a prompt, apart from the network path check, which still applies. Whether Claude may edit files there is decided by the permission mode that is currently active.